`settings` and `sources` are read-only blocks of the `anthropic_beta_claude_tag_slack_workspace` data source in the Anthropic Terraform provider. `settings` contains six members: `enabled`, `environment_id`, `guest_policy`, `instructions`, `model` and `reply_mode`. `sources` gives, for each setting, the settings level that its value in `settings` comes from.

```hcl
output "model" {
  value = data.anthropic_beta_claude_tag_slack_workspace.main.settings.model
}

output "model_level" {
  value = data.anthropic_beta_claude_tag_slack_workspace.main.sources.model
}
```